Before recommending a note-extraction tool, a QA lead wants to see how it copes with deliberately misleading text, and which kind of mistake it makes when it fails. The clinical-note-extract skill in Anthropic's experimental Claude for Healthcare plugin has an evaluation in `evals/note-extract/`. It consists of 9 synthetic adversarial cases covering 15 trap types, such as negation, family_history and unit_confusion. Every gold field, meaning an expected correct answer, is tagged with the trap it tests, which makes accuracy reportable per rule. The QA lead runs it with:

```
bun evals/note-extract/scripts/cli.ts run
```

The results table in the skill's README comes from a single run, so ±1 variance across runs is to be expected.